**When a Zoom web app is stuck at 360p with one video**

A sending resolution capped at 360p, only one video rendering, and no virtual background or background noise suppression together describe a Zoom Web SDK app that lacks one capability. Sending 720p, Virtual Background, multi-video gallery view and noise suppression all depend on it. That capability is SharedArrayBuffer (SAB), as the HD Video Resolution guide of the partner-built Zoom plugin in Anthropic's knowledge-work-plugins repository explains.